**Pointing Claude Desktop on 3P at a different AWS credentials folder**

*New to this. My AWS config and credentials files live in a custom folder. Where does Claude Desktop look for them, and can I change it?*

You can change it with the managed-configuration key `inferenceBedrockAwsDir`, shown in the app as "AWS config directory." The key is a string, available since version 1.2581.0 of Claude Desktop on 3P, and it sets the folder that contains the AWS config/credentials files.

If you leave it alone and no bearer token is set, the folder defaults to `~/.aws`. The key is consent-required: by default, a value sent by a bootstrap server needs the user's approval before it applies, while a value in an MDM profile, the local configuration file or the Enterprise Admin Console needs none.